**Check security before adding a third-party server to Claude**

Claude can read from and take actions in a service that nobody has verified if you connect it by URL, so the security and privacy guidance deserves a review first. The requirement for adding such a service is small: any third-party connector qualifies once you hold the address of its remote Model Context Protocol (MCP) server. A connector added to Claude this way is called a custom connector.